**Agentic browser use and how it appears to a website**

Some Claude products can carry out a task on the web by operating a browser that Anthropic hosts. Claude Duet is one of them. The user directs the work, and the hosted browser completes the task on that user's behalf. Anthropic calls this agentic browser use.

This traffic is a different thing from Anthropic's robots. The robots are crawlers and fetchers, a group that includes ClaudeBot, Claude-User and Claude-SearchBot. A site owner who already recognizes those names has not yet accounted for agentic browser use, which identifies itself in its own way.

Each agentic request is sent by a real browser that runs on Anthropic's infrastructure. The User-Agent header, the line in which a client describes itself to a server, is therefore the browser's own. Anthropic adds one element to it, the token `Claude-Agent`, which signals that a hosted Claude agent is driving the browser.

A website owner has two signals for recognizing these visits. One is the `Claude-Agent` token in the User-Agent header. The other is the source IP address, which Anthropic publishes at https://claude.com/.well-known/sail under Claude-Agent. The header can be sent by anyone, so the address is what confirms that a request is genuine.

Once the traffic is identified, the owner chooses whether to allow it. That choice decides whether the site's users can ask their Claude services that rely on this type of agentic browser use to complete tasks on the site. A shop that allows Claude-Agent traffic lets its customers direct such a service to work on the shop's pages. A shop that disallows it removes that option for them.